**Comparison: by_wallet and by_asset modes in tres-erp-rule-suggestions**

The tres-erp-rule-suggestions skill in the TRES Finance plugin for Claude Code distinguishes two cost basis modes. The mode says whether a crypto organization's inventory is tracked per wallet or per asset, and it sets the primary condition for the ERP rules that assign inventory accounts.

| | `by_wallet` | `by_asset` |
|---|---|---|
| Inventory tracked | Per wallet | Per asset, across the entire organization |
| Primary condition for inventory rules | Wallet | asset_class |
| Wallet conditions on inventory rules | Wallet is the primary condition | None |
| Account names that confirm the mode | Wallet-named, such as "Wallet 21 - Digital Assets" | Asset-named, such as "Digital Assets - Bitcoin" |

The setting `cost_basis_by_internal_account: True` also indicates by_wallet mode.

The last row of the table is the skill's cross-check. Claude is told to compare the mode against the chart of accounts, treating wallet-named inventory accounts as confirmation of by_wallet and asset-named ones as confirmation of by_asset.

A chart of accounts may hold nothing more specific than a generic "Inventory Asset" account. The skill's account gap analysis addresses that case: Claude should recommend creating per-asset or per-wallet accounts for the significant assets or wallets.

One question in the gap analysis is not tied to either mode. Some organizations prefer a single combined Realized Gain/Loss account to separate gain and loss accounts, so the skill tells Claude to ask the user which arrangement the organization wants.